**Questions and answers: Walden Yan on Cognition's work with Claude**

**Who is Walden Yan?**
He is co-founder and CPO of Cognition, the company behind the AI software engineer Devin. Along with CEO Scott Wu, he took part in "Building an autonomous AI engineer: A Q&A with Cognition," a customer interview published by Anthropic. Its topics were the difference between autonomous agents and code-completion tools, the influence of Claude's capabilities on Devin's evolution, and the future of software engineering.

**How fast does a new Claude model enter Devin's production workflows?**
Yan said Cognition tries to implement it as soon as access arrives. He added a condition: "If we're confident the model is strictly better than what we have out there, we'll usually straight swap out on day one."

**Does feedback flow only from Anthropic to Cognition?**
No. Yan described a loop that goes both ways. Anthropic has sent engineers to work alongside Cognition and try new capabilities with models. In the other direction, Cognition gave feedback and sent many examples, and Yan said that input did improve future models.

**Why does he care about bug response?**
In Yan's view, much of software engineering consists of maintenance and fixing bugs, as opposed to building new software. Freeing up engineers' time by having Devin automatically start responding to bugs would be massively helpful, he said.

**What model skill supports that?**
At the time of the interview, Yan reported that Cognition was seeing the new Claude models get quite good at using third-party MCPs to look at logs and incidents.